# Before and After Claude at Quantium: Reported Time Savings

Anthropic's customer case study on Quantium, a data analytics and AI consulting company, reports time savings in several kinds of work after Quantium adopted Claude. The figures are stated in different ways and apply to different scopes.

| Work | Earlier | With AI |
|---|---|---|
| Complex client proposals | Weeks | Hours |
| Coding tasks | Days | Hours |
| Developing a new leadership program | 64 days | 32 days |

**Proposals.** Quantium's team built an AI system to help write business proposals and bid responses. The reported cut in work time was "up to 90%," which is an upper bound.

**Coding.** The strongest result belongs to Quantium's top-performing technical teams, which had the majority of their code written by AI. Tasks that previously took days were being completed in hours. AI-driven development for the vast majority of all coding work was a target that Quantium was pursuing as adoption spread to more teams.

**Training development.** This is the most exact figure of the three, and it comes from a single project. The team creating a new leadership program used AI to help plan the curriculum and create content. Development time was halved, from 64 days to 32, and the case study says high quality standards were maintained.

One further number describes breadth of use instead of speed: 89% of Quantium's team members used AI daily in their work.